**I figured the MCP tunnels renewal command checks expiry first and leaves a healthy cert alone. True out of the box?**

Not by default. With MCP tunnels on Claude Platform (research preview), `setup renew-cert` has a `--renew-before` flag whose default is `0`, and `0` means that the command always renews. To get the check you expected, pass a duration. The command then skips renewal whenever the existing server certificate has more than that duration left. For example, `--renew-before=240h` leaves the certificate untouched while more than ten days remain. `setup renew-cert` is a subcommand of the `setup` binary in the `mcp-proxy` image.